An employee who has a question to answer or a decision to make may need information held in several company systems. Glean's Claude Marketplace listing describes a tool that gathers information from the connected systems so the employee can reach an answer or an informed decision using company knowledge. The tool runs with Claude models and is called Glean Assistant.